**Q: Does the knowledge-wiki quickstart run every agent on Sonnet out of the box? That's what I figured, given it's a multi-agent build.**

It doesn't. By default, the knowledge-wiki quickstart in the anthropics/claude-quickstarts repository splits the work across two models. The agents that read run on `claude-haiku-5-5` (Claude Haiku 5.5): these are the extractors, the resolver, the analyzers, the organizer and the analysts. Only two roles run on `claude-sonnet-5-5` (Claude Sonnet 5.5). One is the lead agent, which writes the workflow. The other is the raw-documents baseline, which searches the documents with no wiki for the cost comparison. Environment variables such as `COOKBOOK_MODEL` change these defaults.